**Q: I'm a bit nervous about letting Claude Tag process customer calls. Whose name ends up on the tickets, and does the customer get anything?**

Claude Academy has a worked example of Claude Tag handling a customer call transcript. There, the tickets were filed under Claude's name, and nothing was sent to the customer. The recorder had posted the transcript in the project channel with @Claude included, and because Respond automatically was on, Claude replied although no person had tagged it.

In this workflow, Claude's output is the decisions and action items in the transcript's thread, the tickets in the tracker and a page of notes. Review the action items against the transcript before work starts.